**So I asked Claude "What's the S&P 500 at today?" and got a block naming my function instead of a price. What now?**

That is how client tools (tools your code runs) work in the beta Claude Messages API. The model requests a call with a `tool_use` block:

```json
{"type": "tool_use", "id": "toolu_01D7FLrfh4GYq7yT1ULFeyMV", "name": "get_stock_price", "input": {"ticker": "^GSPC"}}
```

Run your `get_stock_price` tool with `{"ticker": "^GSPC"}`. You can then return the outcome in a subsequent `user` message, as a `tool_result` block:

```json
{"type": "tool_result", "tool_use_id": "toolu_01D7FLrfh4GYq7yT1ULFeyMV", "content": "259.75 USD"}
```

Copy the `id` of the `tool_use` block into `tool_use_id`, so the two values match. Sending a result back is optional.